**Updating Claude Desktop on Linux with `apt upgrade`**

`sudo apt update && sudo apt upgrade` is how the Claude desktop app, in beta on Linux, receives new versions from a terminal. The app doesn't update itself on Linux, so new releases come from Anthropic's apt repository along with the system's regular package updates. The distribution's graphical software updater picks up new versions as well.

```bash
sudo apt update && sudo apt upgrade
```